After a reorganization, Ingrid, who administers accounts at an insurance firm, has dozens of teams to move in and out of a trace export. She asks whether she must do it one by one and whether there is a ceiling.

The Claude API offers two ways to change the workspace list of a telemetry destination, the OpenTelemetry destination registered for an organization. She can add or remove a single workspace per request, using `POST` or `DELETE` on `/v1/organizations/telemetry_destinations/{destination_id}/workspaces/{workspace_id}`. Or she can replace the whole list with an update to the destination, `POST /v1/organizations/telemetry_destinations/{destination_id}`. For a large reshuffle the replacement does it in one request. Either way, a list holds at most 1,000 workspaces. These lists belong to destinations of the `include` or `exclude` kind.